**An automated PR "fixed" our Bedrock `ValueError` with the line below. Safe to approve?**

```python
client = AnthropicBedrock(aws_region="us-east-1")
```

Only after someone confirms that the application was really running in `us-east-1`. That value was the implicit default in the 0.x releases of the `anthropic` Python SDK, which warned and fell back to it when no region was configured. Version 1.x raises `ValueError` at construction instead. Hardcoding the old default is correct when the app actually depended on that fallback, and it is a guess otherwise. Keep in mind that `aws_region=` outranks `AWS_REGION`, `AWS_DEFAULT_REGION` and the boto3 session / `aws_profile` region, so a guessed value would override a region that the deployment provides. Until it's confirmed, mark the call as needing `aws_region=` or `AWS_REGION`.